**How does a client know a call needs its decision?**

It looks for the value `ask` on the call's event. In Claude Managed Agents (beta) sessions with async tools, three event types can carry it: `agent.custom_tool_use`, `agent.mcp_tool_use` and `agent.tool_use`. On seeing it, the client reviews the call without leaving the stream unread, then replies with a `user.tool_confirmation` event. The field that holds the value is `evaluated_permission`, which C# and Go call `EvaluatedPermission` and Java and PHP call `evaluatedPermission`.